# The PluginVersion object returned by Create Plugin Version

When an upload to `POST /v1/organizations/plugins/{plugin_id}/versions` succeeds, the Claude API answers with HTTP 200 and a JSON PluginVersion object, the stored record of the new version. The endpoint belongs to the Plugins API, which serves Claude Enterprise organizations only; Claude Platform (Claude Console) organizations and organizations with HIPAA readiness enabled are excluded.

A PluginVersion has twelve fields: `id`, `components`, `content_scan`, `created_at`, `created_by`, `description`, `display_name`, `manifest_version`, `plugin_id`, `reach`, `release_notes` and `type`. The last of these is always `"plugin_version"`. An excerpt from a sample response shows four of them:

```json
{
  "id": "pluginver_01KaZmQpRsTuVwXyZ2b4c6d8",
  "components": [
    {
      "description": "description",
      "name": "review-pr",
      "type": "skill"
    }
  ],
  "created_by": {
    "email_address": "user@example.com",
    "type": "user_actor",
    "user_id": "user_01WxYzAbCdEfGhJkMnPqRsTu"
  },
  "plugin_id": "plugin_01JyHfbRkZvD1gW7oTqXc3Ne"
}
```

Two identifiers describe different things. The `id`, which begins with `pluginver_` here, names the version itself, and `plugin_id`, which begins with `plugin_`, names the Plugin that the version belongs to.

The contents of the version are listed in `components`. In this sample the array holds one entry with a `description`, a `name` and a `type`: a skill called `review-pr`. The field is null when the contents are not enumerated.

The uploader appears in `created_by`. The sample records a `user_actor` with an `email_address` and a `user_id` that starts with `user_`. When the uploader is not recorded, the field is null.